**How much of the upgrade happens while the server is down?**

*Question:* Scheduling question for self-hosted Claude Managed Agents. Does everything happen during the outage, and does every update need one?

*Answer:* The server is unavailable while you switch releases, so plan a maintenance window for that. Preparation comes earlier: extract the new release and give it a copy of your settings before the window opens.

Patch releases, where only the third number of the version changes, are lighter. They carry no migration (database schema change), so you can skip the backup and the release-specific "From" changes, which are the lists of adjustments tied to the release you are leaving. On Kubernetes a patch release also lets you leave your servers running. That allowance is specific to Kubernetes.